**The Embat plugin for Claude has just one tool, correct?**

Correct. The Embat listing in the Claude marketplace shows a single entry under Tools:

```
ask_tellme
```

The name matches TellMe, which the listing describes as read-only and as inheriting the user's existing permissions. Although `ask_tellme` is the only tool listed, the plugin's stated coverage spans several areas: cash, debt, treasury forecasts, accounting, PSP reconciliations, payments, and intercompany positions, all queried in plain language and answered with real numbers from Embat.